Suppose a Workload Identity Federation rule for the Claude API expects the subject `repo:your-org/your-repo:ref:refs/heads/main`, and a pull-request run in GitHub Actions presents `repo:your-org/your-repo:pull_request`. The `sub` claim ends differently for `ref:...`, `environment:...` and `pull_request` events, so the exchange is denied. No other cause on the GitHub Actions side is more common. The attempt's authentication history entry in the Claude Console gives the reason as `match_subject_prefix`.